The `tres-asset-balance-validation` skill, part of the TRES Finance plugin for Claude Code, works wallet by wallet. For each EVM wallet it compares per-asset token amounts in TRES Finance with those in DeBank, and the comparison includes the underlying tokens of DeFi positions. It then flags six kinds of result: matches, minor differences, major discrepancies, missing assets, untracked tokens and unmatched positions.